Priya builds an assistant for a bike-rental shop, and it looks up stock through a function in her own code. In her first test, the agent announces a lookup and then goes quiet. She assumes it has crashed.

The Claude Managed Agents session is actually waiting for her. When the agent calls a custom tool (one that her application runs), the event stream delivers an `agent.custom_tool_use` event with the tool's `name`, its `input` and an `id`. A `session.status_idle` event follows with `stop_reason.type` set to `"requires_action"`, and the session stays paused until the application answers. Her loop over the Python SDK's event stream has to watch for both events:

```python
with client.beta.sessions.events.stream(session_id=session.id) as stream:
    for ev in stream:
        if ev.type == "agent.custom_tool_use":
            print(ev.id, ev.name, ev.input)
        elif ev.type == "session.status_idle":
            stop = getattr(ev, "stop_reason", None)
            if stop is not None and stop.type == "requires_action":
                print("paused until results are sent")
```